Connecting an account, checking the link's status and disconnecting it each have their own tool, and the pattern repeats for Google and for Microsoft. Google's trio is `connect_google`, `google_link_status` and `disconnect_google`, mirrored on the Microsoft side by `connect_microsoft`, `microsoft_link_status` and `disconnect_microsoft`. These tools are part of Rockhopper MCP, the Claude marketplace entry that connects governed spreadsheets, presentations and documents to an AI assistant.